SEP-2164, created on 2026-01-28, addressed an interoperability problem in the Model Context Protocol (MCP). SDKs returned inconsistent error codes when a resource did not exist, so clients could not reliably detect that condition across implementations. A client that needed to tell "resource not found" apart from other errors had to handle every variant, namely `-32002`, `-32602`, `-32603` and `0`. The proposal's remedy was a single code, `-32602` (Invalid Params).